**`MEETING_SDK_JWT`**

`MEETING_SDK_JWT` is the generated signature in a Zoom Meeting SDK app. The Meeting SDK reference in the Zoom plugin for Claude, a partner-built plugin in Anthropic's knowledge-work-plugins repository, lists it as a runtime-only value, apart from the six standard `.env` keys such as `ZOOM_SDK_KEY` and `ZOOM_SDK_SECRET`. Its instruction for the value is short: "Generate server-side and keep short-lived."